`previous_message_id` on a Claude API message thread (beta) should always hold the thread's latest response `id`. A thread is append-only, and any given response `id` can be continued one time. Editing an earlier message or branching from it isn't possible within the thread. For either, send a new create request with `"thread": {"type": "create"}` to begin a separate thread.